`incident-triage-runbook` is a skill in the "Ship Your First Managed Agent" workshop, which lives in Anthropic's GitHub repository anthropics/cwc-workshops. It holds an SRE (site reliability engineering) team's runbook for triaging production latency and error-rate incidents on the workshop's fictional e-commerce stack. The skill's `description` field states when an agent should use it:

```
name: incident-triage-runbook
description: The SRE team's runbook for triaging production latency and error-rate incidents. Use this whenever investigating an incident, a latency spike, elevated error rates, or when asked "what caused X" about a production service.
```

The workshop is a sample that is not maintained and does not accept contributions.